**Q: MCP tunnel on Docker Compose, Claude Enterprise. No Helm here. Where's my release number?**

Open the `.env` file in your deployment directory and read the image digests there. A digest is the `sha256:` value listed for each image, and on Docker Compose those values are how you identify an MCP tunnel release in Claude Enterprise. Compare them with the digests published for each release. Release 3.0.0 has these:

```text
tunnel-gateway v1.0.0
sha256:c146ff0fe686494319ef97252d598165e0ae04f75ab0be15b1639bb4db176593

tunnel-client v0.4.9
sha256:c2c8d7e0b49f5cd892d76e9912d87a7c543d929425637d7d2fa7a57d1444f94b
```

If both digests in your `.env` file match, you have release 3.0.0. That name comes from the Helm chart version, because releases are listed under the chart version even when you deploy with Docker Compose.